A cinema chain's scheduling assistant reaches Claude through Microsoft Foundry. Its developer is tired of resending distributor booking sheets, wants to store them once, and assumes they will vanish after the request that uses them.

The Files API covers the storing: a sheet is uploaded once and cited afterward by its `file_id`. The feature is stable on Microsoft Foundry (hosted on Anthropic), and equally on the Claude API, Claude Platform on AWS and Claude Models on Google Cloud (Anthropic managed).

The assumption about vanishing is wrong. A stored file is retained until it is explicitly deleted or reaches its configured expiration, and for that reason the Files API is not eligible for zero data retention (ZDR). To clear out last month's sheets, the assistant uses the delete operation or relies on the expiration configured for those files.